**The 64 MiB cap on messages in a model call**

One model call from a self-hosted Claude Managed Agents server can hold up to 64 MiB of messages by default, or `67108864` bytes. Oversized messages get two reductions in order: dropping images and PDFs, then summarizing. A session whose messages remain over the cap after that is ended. A higher cap is appropriate in one case only, where a model gateway accepts calls larger than the default. The cap is configured with `limits.max_model_request_bytes` (`CMA_LIMITS__MAX_MODEL_REQUEST_BYTES`).